The cleanup command `cma-clean-workspaces now` removes session volumes in self-hosted Claude Managed Agents on Docker Compose when disk space is low but the disk isn't yet full. It targets archived sessions and sessions past the idle limit, and their files are deleted permanently. Copy the files that you need from finished and idle sessions, archive finished sessions from your API client, and export `COMPOSE_PROJECT_NAME` if your project name is custom. Then run it from the directory that holds `docker-compose.yml`:

```bash
docker compose exec sandbox cma-clean-workspaces now
```